Claude's effort parameter, set on a Messages API request as `output_config.effort`, governs how many tokens go into a response. Its data handling status is stated for one endpoint: `/v1/messages`, when the request uses `effort`. Such requests are eligible for zero data retention (ZDR). The eligibility comes with a condition, since restrictions apply to the models designated as Covered Models.